**Generating a slide deck with the Claude Messages API**

To have Claude Opus 5.6 produce a presentation file, send the request as a normal user message and make the presentation skill available in a code execution container. The Python pattern uses the non-beta messages method:

```python
response = client.messages.create(
    model="claude-opus-5-6",
    max_tokens=16000,
    container={"skills": [
        {"type": "anthropic", "skill_id": "pptx", "version": "latest"},
    ]},
    tools=[{"type": "code_execution_20260521", "name": "code_execution"}],
    messages=[{"role": "user", "content": "Create a 3-slide presentation on X"}],
)
```

Both `container` and `tools` must be set. The package doing the work is Anthropic's pre-built Agent Skill whose `skill_id` is `pptx`.